How does an Anthropic SDK client prove its identity when calling Claude on Google's managed Agent Platform service? It relies on Google Cloud credentials rather than a token the developer fetches for cURL. For Claude Models on Google Cloud (Google managed), the SDK picks up Application Default Credentials, and setting them up may involve this command:

```bash
gcloud auth application-default login
```